Two SDK pairs matter when you spell field names for Claude Enterprise project reports (beta) in the Analytics API. Java and PHP agree on the project's name and the bucket width, `projectName` and `timeBucketWidth`, yet part ways on IDs: Java has `claudeProjectId` and `projectId`, while PHP has `claudeProjectID` and `projectID`. C# and Go agree on all seven fields and start each with a capital. A project's ID is `ClaudeProjectID` in the report and `ProjectID` in the lookup, alongside `ProjectName`, `TimeBucketWidth`, `Amount`, `Usage` and `Cost`.